**Why one TypeScript handler must cover iteration and the final read**

A `try` placed only around `await stream.finalMessage()` can miss an unparseable tool input. In an application that also runs `for await (const event of stream)`, the rejection lands on that loop instead. The final read rejects only when events are not being iterated. For tools streaming unvalidated input through the Claude API's `eager_input_streaming` flag, the handler therefore spans the full consumption of the stream. The timing follows from the TypeScript SDK building tool input at the `content_block_stop` event.